An admin connecting Claude Desktop on third-party inference to BigQuery or another of Google's remote MCP servers might look for a callback address to register on the OAuth client in Google Cloud, but there is none to enter. Loopback redirects are accepted without any configuration by the kind of client this setup calls for, which is Google's **Desktop app** application type.